**The `foundry` provider in a Claude apps gateway**

`provider: foundry` routes a Claude apps gateway's model requests to Microsoft Foundry. The entry sits in `upstreams`, the `gateway.yaml` section that defines where inference goes. The gateway derives the endpoint from `resource`, so `example-foundry` becomes `https://example-foundry.services.ai.azure.com`. An optional `base_url` overrides that derived endpoint for sovereign clouds such as Azure Government.

```yaml
upstreams:
  - provider: foundry
    resource: example-foundry
    auth: { use_azure_ad: true }
```